**Q: My picture is sideways and I have more than one camera plugged in. In the Zoom Video SDK for Linux, is there a way to rotate my video and see which cameras are available?**

The video helper does both. It is an `IZoomVideoSDKVideoHelper`, returned by `getVideoHelper()` on the SDK object. The Zoom plugin's Video SDK Linux guide shows `rotateMyVideo(90)` for rotation and `getCameraList()` for listing cameras; the latter returns an `IVideoSDKVector<IZoomVideoSDKCameraDevice*>*`, a pointer to the SDK's vector of camera devices. The same helper turns video on and off with `startVideo()` and `stopVideo()`.

```cpp
IZoomVideoSDKVideoHelper* video = video_sdk_obj->getVideoHelper();
video->startVideo();
video->stopVideo();
video->rotateMyVideo(90);
IVideoSDKVector<IZoomVideoSDKCameraDevice*>* cameras = video->getCameraList();
```